Answering a research question can mean gathering details by hand from several Benchling entries or projects. Claude can do that gathering and return a single answer that draws on study data, experimental results, notebook content, and structured records together. This merging of Benchling data types into one response is provided by the Benchling integration, the connector between Claude and the Benchling R&D platform.